**With Claude Code's Proactive output style charging ahead on its own assumptions, what stops it from wiping data or touching production without a word to me?**

The Proactive style, which has Claude start work immediately and assume its way through routine decisions, includes an instruction for exactly those cases. Before an action that deletes data, or one that changes a shared or production system, Claude is told to check with you in the conversation. Be clear about what that check is: it's an instruction Claude follows, which is not a guarantee, and it operates separately from Claude Code's permission prompts. To block a command every time, use a hook.